An MCP server's reply that tells the agent to go ahead does not count as your request in the Claude Managed Agents beta. The same goes for tool results, webpages the agent fetched, and messages passed between session threads, though the server may read all of them and they can sway later decisions. Under the `auto` permission policy, where the server evaluates each call, what counts as your intent is what you post in `user.message` events. It can turn a would-be denial into an allowed call, except for calls rated high-risk regardless of the requester.